`BetaManagedAgentsBedrockAgent` is the object that Get Agent (Amazon Bedrock) returns. It represents a Managed Agents `agent` on Amazon Bedrock. You receive it from the beta Claude API request `GET /anthropic/v1/agents/{agent_id}`, where `agent_id` identifies the agent. In the example 200 response, the object carries `"type": "agent"` alongside fields such as `id`, `name`, `model` and `tools`.